**commands/hello.md: format of a plugin command**

`commands/hello.md` is the only command in the `hello-world` sample from the plugin-structure skill's minimal plugin example (plugin-dev, anthropics/claude-plugins-official). It shows the form of a Claude Code plugin command: a markdown file in the `commands/` directory. The file opens with frontmatter, a block of fields between two `---` lines, which gives `name` and `description`. A markdown body of instructions follows. The file begins like this:

```markdown
---
name: hello
description: Prints a friendly greeting message
---

# Hello Command

Print a friendly greeting to the user.
```